# Questions and answers: getting started with anthropics/commerce-agents

**What must be installed to try the demos?**
Python 3.11+ and Node 22. After cloning the repository and activating a virtual environment, the setup is:

```bash
pip install -r requirements.txt       # the seven packages and their pinned dependencies
cp .env.example .env                  # add ANTHROPIC_API_KEY
(cd examples && npm ci)               # the eight web apps share one workspace
python scripts/run_demo.py retail     # API :8000 + storefront :3000
```

**How does one see the staff-facing portal?**
`scripts/run_demo.py` launches the storefront unless told otherwise. The `--merchant` flag swaps in the portal, and `--all` runs the two together.

**Which verticals exist, and on which ports?**
There are four. `retail` serves its storefront on :3000 and its portal on :3100, `travel` uses :3001 and :3101, `telecom` uses :3002 and :3102, and `entertainment` uses :3003 and :3103.

**How does a developer move from the demos to their own agent?**
Through commerce-builder, a Claude Code plugin that scaffolds an agent on the repository's packages against the developer's systems, or reviews an existing one. The clone must be present, since the plugin reads it as the reference.

```bash
claude plugin marketplace add anthropics/commerce-agents
claude plugin install commerce-builder@claude-commerce-agents
```

**Which plugin command comes first?**
For a new agent, `/scaffold-commerce-agent` asks about the stack, plays the plan back and builds the project, after which `/add-commerce-flow` and `/author-commerce-evals` carry the work on. For an agent that already exists, `/review-commerce-agent` is the entry point.

**Do the command names have to be typed?**
No. A request that matches a command's description also triggers that command.